The REVIEW.md file of Anthropic's anthropic-sdk-rust repository opens its list of "Important" findings, the items that reviewers report alongside functional bugs, with two checks. The first is any violation of the repository's `CLAUDE.md` file, and the reviewer is told to quote the rule that was broken. The second is a new public name, parameter or option that the pull request (PR) description does not list.